**Why one course project contains both halves of MCP**

Showing how the two sides of an MCP connection interact is the only reason the Claude Academy course "Claude with Amazon Bedrock" has learners write both of them. That arrangement is a teaching device and differs from ordinary practice. In a typical project, a developer writes just one side: the MCP server that offers functionality such as tools, or the MCP client through which an application reaches that server.